The `cold-start-interview` skill of the law-student plugin (Anthropic's claude-for-legal repository) saves its result, the completed practice profile, to this path, creating parent directories as needed:

```
~/.claude/plugins/config/claude-for-legal/law-student/CLAUDE.md
```

The file includes the headings `## Who's using this` and `## Available integrations`. Its structure is scaffolded from the template at `${CLAUDE_PLUGIN_ROOT}/CLAUDE.md`.